The setup guide for a warehouse shift-scheduling product has a half-written chapter for customers on Microsoft Foundry. The developer writing it has listed the model name and wonders whether customers have anything else to select.

They do. On Microsoft Foundry, Claude Opus 5.6 requires the **Hosted on Anthropic** hosting option, so the chapter needs these steps:

1. Check the model-specific data retention requirements, as users of a cloud platform should do first. Claude Opus 5.6 requires 30-day data retention unless the organization is eligible to use it with zero data retention.
2. Choose **Hosted on Anthropic** as the hosting option.
3. Specify the model ID `claude-opus-5-6`, which is the same ID that the Claude API uses.

A guide that gives only the model ID omits a required choice.